`claude ultrareview`, the Claude Code subcommand that runs the research preview ultrareview cloud review non-interactively, exits with one of three codes:

- **0**: the review completed, whether or not it produced findings.
- **1**: the review failed to launch, was stopped before finishing, hit a cloud session error, or timed out; or the folder isn't trusted, including answering `n`, pressing Enter, or pressing Ctrl-C at the trust question.
- **130**: Ctrl-C was pressed while launching the review, waiting for findings, or sending the `--post` comment.